Someone who changes a matter's ledger row by hand in the Litigation Counsel Plugin (`litigation-legal`, anthropics/claude-for-legal) is permitted to do so, but should also record the change in that matter's event log, `history.md`. Apart from such manual edits, the ledger receives its content from the `/matter-intake`, `/matter-update` and `/matter-close` commands. The ledger in question is the file `matters/_log.yaml`.